Which platforms give Claude PDFs through the Messages API alone and require the file to be base64-encoded in the request? Two match that description: Amazon Bedrock (bedrock-runtime) and Claude Models on Google Cloud (Google managed). All models are covered on both. Each has a similarly named sibling with different terms. Amazon Bedrock adds Managed Agents while keeping the base64 rule, and Claude Models on Google Cloud (Anthropic managed) adds Managed Agents without that rule.